**How old a launcher's Claude Code copy may be**

An SSH host's corporate launcher that runs its own, older Claude Code can still work with Claude Desktop on 3P, except in setups that demand the exact version, such as `sshHostProgramsPreinstalled` set to `true`. A margin of 10 patch releases, with 2.1.341 as the floor, applies from Claude Desktop 19.28495.1 and before 20.3155.0, so passing 2.1.355 gives 2.1.345 to 2.1.385. A margin of 13, which a later Claude Desktop can return to 10, gives 2.1.345 to 2.1.388 around the passed version 2.1.358 and belongs to Claude Desktop 20.3155.0 to 20.12914.0.